**How to work with Webex meetings from inside Claude**

The Webex Suite MCP, offered in the Claude marketplace as Webex for Claude, lets a user handle meetings by asking Claude in plain language. According to its listing, it runs through the Webex account the user already has, so there is no new login to create and no extra setup to complete. The steps below use the listing's own example prompts.

1. **Check the calendar.** Upcoming and past meetings can both be viewed. To see what lies ahead, ask "What meetings do I have this week?"
2. **Schedule or change a meeting.** Meetings can be created or updated, as in "Schedule a 30-min call with my team on Friday at 2pm."
3. **Review attendance.** A user can ask who attended a meeting and what their status was.
4. **Catch up afterwards.** A summary is requested with a prompt such as "Summarise my last team meeting."
5. **Open the record.** Recordings and transcripts are accessible too, for example through "Show me the transcripts from yesterday's product review."

Six of the tools named on the listing relate to meetings:

- `webex-list-meetings`
- `webex-get-meeting-status`
- `webex-get-meeting-summary`
- `webex-manage-meeting`
- `webex-list-recordings`
- `webex-list-transcripts`

Plain requests work the same way outside meetings. The listing shows "Find all my unread messages for today" for messaging and "Find Vidcast videos about the new product onboarding." for Vidcast video.